**How the Compliance API reports Security posture attestation changes**

An attestation on the Security posture page is an organization's recorded position on a security control. When an attestation changes, the Compliance API's Activity Feed records an activity of type `org_security_control_attestation_updated`. These activities can be ingested into a security information and event management (SIEM) system.

Access has two prerequisites. The Compliance API has to be enabled, and the caller needs a Compliance Access Key that covers the organization and holds either the `read:compliance_activities` scope or the `read:org_audit` scope.

One activity type covers the life of an attestation. It appears when someone records an attestation, changes it, saves it again, or clears it, and also when the attestation ends automatically. The `actor` object tells the two origins apart: a person's change carries a `user_actor`, while an automatic change, such as one whose `action` is `lapsed`, carries a `system_actor`.

The origin also affects how to read `created_at`. For a person's change, it is the time of that change. For an automatic change, it is the time at which the change was recorded, and that moment can fall after the change itself.

Beyond the standard Activity fields, this type adds five fields, all strings: `control`, `action`, `status`, `previous_status`, and `review_date`. The `control` field identifies the security control that the attestation applies to, with values such as `oauth_conditional_access` or `directory_sync_enabled`. Treat that identifier as an opaque string rather than something to split or interpret.